Deployment, in a Claude Platform migration away from a legacy workspace key, means swapping the new personal or service account key in wherever the integration reads the old one. The usual locations are the `ANTHROPIC_API_KEY` environment variable and a secrets manager entry. The Python SDK handles both patterns:

```python
client = Anthropic()  # reads ANTHROPIC_API_KEY
# Or pass a key that you load from a secrets manager:
# client = Anthropic(api_key=key_from_your_secrets_manager)
```

If the new key is scoped to the organization, Claude API requests must also carry `anthropic-workspace-id`.